**Q: Collector runs on each laptop at a loopback address. No telemetry from SSH Code sessions. Why?**

The loopback address is the cause. In Claude Desktop on 3P (third-party deployments), `otlpEndpoint` names the collector that receives OpenTelemetry logs and metrics, and Code sessions on an SSH host send to that collector too. For this to work, the SSH host must be able to reach the configured address. When the address is a loopback address, sessions over SSH send nothing to it.

To receive telemetry from those sessions, set `otlpEndpoint` (available since version 1.2581.0) to a non-loopback address that the SSH hosts can reach.